Claude Code 101, the introductory Claude Academy course on Claude Code, contains 12 lessons and 1 quiz. The listed duration is 1.5 hours. Across those lessons, learners cover what Anthropic's agentic coding tool is, how it works, and the core workflows for real work, with the single quiz included alongside the lessons.